An auction house's agent on the Claude API researches whole estates, lot by lot, and its conversations grow long with bulky provenance records. The developer wants to keep that history under control but faces several options. The goal decides which one fits. If the context window is filling, context editing clears old tool uses or thinking; it makes room but is not a savings lever. If the bill is the problem, compaction (server-side summarize-and-continue) pays only in sessions long enough to need it. Client-side pruning collapses a finished phase's results, but on models that run the preserved-thinking check it invalidates every later thinking block. A subagent, meaning a nested loop, keeps a self-contained step's heavy results out of the parent. The house's single-lot quick valuation bot needs none of these, because short loops never trigger them and the machinery is pure overhead.